**Q: I assumed the Claude Cowork intro course on Claude Academy tests you after every section. How many quizzes should I plan for?**

Plan for one. "Introduction to Claude Cowork" on Claude Academy has a single quiz, titled "Quiz on Claude Cowork" and labeled "Quiz 1 of 1". Its listed length is 8 minutes. You reach it at the end of the course, in the "Check your understanding" section, right after the lesson "Wrap up and next steps". The four lesson groups that come earlier have no separate quizzes of their own. The item that follows the quiz is the course's completion badge.